**Q: I asked Claude to call AWS and it reported a 403 starting with `request blocked: federated connections work only in agent sessions`. Did I get the trust policy wrong?**

That reason points to where you asked. In Claude Tag, an HTTP 403 whose reason begins with that text means the request came from a personal session, such as a direct message with `@Claude`. A personal session runs under a person's own account, and federated connections, including an AWS role connection, are available only in agent sessions such as a Slack channel. A trust policy problem looks different: CloudTrail shows `AccessDenied` on the sign-in. Before changing anything in AWS, repeat the request from a new thread in a Slack channel where the connection applies.